A streamed turn with Claude's web search tool in the Messages API can proceed in seven stages:

1. `message_start` opens the message.
2. A text block carries Claude's decision to search.
3. A `server_tool_use` block named `web_search` begins.
4. The search query is streamed.
5. The stream pauses while the search runs.
6. A `web_search_tool_result` block brings the results.
7. Claude's response follows, with citations.

The pause in stage five is a normal part of streaming with search.